**Which optional features make Claude Desktop on third-party (3P) pull extra files from `downloads.claude.ai`?**

SSH remote sessions and Python-based desktop extensions both add downloads from that host when you turn them on.

SSH remote sessions download their remote-session components from `downloads.claude.ai`. If your devices use the offline installer, review how SSH remote sessions work with it, since the statement that an offline install doesn't need this host assumes no optional features.

For Python-based desktop extensions, the app can request programs that the extensions need, such as the `uv` package manager, from the same host. It does so unless `disableAutoUpdates`, the managed-configuration key that also stops update checks and downloads of new builds, is set to `true`.